**Channel only** is the claude.ai label for `{"type": "channel_only"}`, one of the guest policy values in the Claude Tag API (beta, Claude Enterprise organizations only). The guest policy, `guest_policy`, applies for everyone in a Slack channel while a Slack guest is in it. Under this value Claude still answers, using only the Bundles attached to the channel itself. Not every organization can necessarily use it: where `channel_only` isn't available, a request that sets it returns `400`.